**Briefing for Registered Investment Advisers: Connectors, Approvals, and Plan Choice in Claude for Financial Advisors**

*Subject:* Claude for Financial Advisors, a plugin from Anthropic for advisory work.

*Which systems it reaches.* A firm comparing the plugin with its own software can start from the names that Anthropic gives. The new connectors go to portfolio platforms, CRMs (customer relationship management systems), and planning tools, and they include:

- Addepar
- BlackRock
- Envestnet
- iCapital
- Orion
- Wealthbox
- Wealth.com
- Zocks

*Who approves actions.* Anthropic describes Claude's role in the plugin as preparing and staging. Briefs and drafts are prepared by Claude. Actions, with CRM updates as the stated example, are staged so that the advisor can approve them. In Anthropic's words, "Claude prepares briefs and drafts and stages actions like CRM updates for the advisor to approve."

*Which plan Anthropic suggests.* For registered investment advisers, the recommendation is an Enterprise plan. The reason given is the audit logs, which support recordkeeping. Anthropic phrases this as a recommendation and addresses it to registered investment advisers specifically.

*Summary.* The plugin has eight named connectors, the advisor approves the actions that Claude stages, and Anthropic points registered investment advisers toward Enterprise plans on account of audit logs.